Marisol runs people operations at a forty-person design studio, and she has just been asked to hire for four roles at once. She wants Claude to help her keep track of every candidate from the first message to the signed offer. The `recruiting-pipeline` skill in Anthropic's human-resources (HR) plugin is written for that job. The plugin lives in the GitHub repository anthropics/knowledge-work-plugins, and the skill's instruction to Claude reads: "Help manage the recruiting pipeline from sourcing through offer acceptance." Skills in the HR plugin are domain knowledge that Claude uses automatically when relevant. The plugin is designed primarily for Cowork, Anthropic's agentic desktop application, and it also works in Claude Code. Marisol installs it with two commands:

```bash
claude plugin marketplace add anthropics/knowledge-work-plugins
claude plugin install human-resources@knowledge-work-plugins
```